**Which tools handle timers and time entries in Claude's law-firm timekeeping connector**

Working with timers from Claude involves three tools: `start_timer`, `stop_timer`, and `get_active_timer`. Time entries are handled by a set of five, of which three have plural names (`create_time_entries`, `list_time_entries`, `release_time_entries`) and two have singular names (`update_time_entry`, `delete_time_entry`). Both sets belong to the connector for PointOne, the AI-powered timekeeping and billing-compliance platform for law firms listed in the Claude marketplace.